An organization that has not been verified by Anthropic cannot use the Mythos 5 model. The way in is an application, and since Anthropic runs more than one verification program, the organization picks the one that covers the work it intends to do. The Cyber Verification Program is one such program. Verification through one of these programs is the condition for access to Claude Mythos 5.